The outside counsel bench is an item in the Landscape pillar of `/cold-start-interview`, the setup skill of the litigation-legal plugin in Anthropic's claude-for-legal repository. For in-house users, the skill tells Claude to record the firms, their lead partners, the matter type, the rate posture and the engagement letter status. Claude also asks for the company's outside counsel guidelines as a seed document, meaning an existing document the user shares so that Claude can learn from it. What is recorded feeds the `/oc-status` skill, which later drafts weekly status requests to those firms.